Before spending half an hour on a conference recording, a freelance developer wanted to check which tools the demo relied on, since she only cared about talks that combined an AI model with several supporting pieces in one project. The description of "Building with Claude on Google Cloud," a session at Anthropic's developer conference Code w/ Claude 2026 San Francisco, settled the question. It said the feedback app would be built "using Claude and Google Cloud alongside subagents, MCP servers, and custom skills." That made five named ingredients: Claude, Google Cloud, and the three additions used with them. The session, led by Ivan Nardini of Google Cloud on May 6, 2026, was planned as a live build ending in a deployed app, so she added its recording to her viewing list.